Claude Cowork is meant for delegating multi-step work to Claude. Research, documents, and browser tasks are examples of the work it takes on. It suits knowledge workers whose day is spent moving information between files, apps, and tools, and who want Claude to take on real work that runs across several steps.